**What the linked billing usage views include**

The User profiles page in the Claude Console and the Usage and Cost Analytics API (beta) are the two monitoring views for Anthropic's linked billing beta. Each one covers every request made for a customer, whether the customer or the platform paid for it. Since linked billing lets the platform choose the payer request by request, a customer's usage in either view can mix both kinds. For that reason the platform should maintain its own record of which requests were customer-paid.